# Design Note: Rolling Out Claude Code on Microsoft Foundry to a Team

This note lists the decisions to settle before several users run the Claude Code CLI against Microsoft Foundry.

**Names.** Provisioning starts at https://ai.azure.com/, the Microsoft Foundry portal, where one new resource is created, followed by deployments for Claude Opus, Claude Sonnet and Claude Haiku. Keep a record of the resource name and of every deployment name. The deployment names become the values of Claude Code's model variables, such as `ANTHROPIC_DEFAULT_OPUS_MODEL` for an Opus deployment.

**Where inference runs.** Each deployment is configured with a hosting option. One possibility is inference on Azure and the other is inference on Anthropic infrastructure, so the team should decide which it wants before creating the deployments.

**Model versions.** A deployment of Claude Code to multiple users should have its model versions pinned before the rollout begins. When versions are not pinned, aliases such as `sonnet` and `opus` resolve to Claude Code's built-in default for Microsoft Foundry, which can lag the newest release and may not yet be available in the account.

**Authentication.** Claude Code supports three methods, and security requirements should drive the choice. An API key goes in `ANTHROPIC_FOUNDRY_API_KEY`. Microsoft Entra ID works through the Azure SDK default credential chain. A bearer token goes in `ANTHROPIC_FOUNDRY_AUTH_TOKEN`.

**What to tell users.** Whichever method is chosen, users will find that `/logout` is unavailable in Claude Code. Their authentication is handled through Azure credentials when Microsoft Foundry is in use.